In Anthropic's Code Modernization Playbook, integration of an agentic coding solution is not limited to development tools. The playbook says it extends to the entire software delivery lifecycle, which means connecting with project management systems, testing platforms and monitoring systems. The stated aim of these connections is to ensure that AI assistance enhances existing workflows rather than disrupting them.